**Which Epiq Discover tool names should I know for projects, files and folders?**

The Epiq Discover listing in the Claude marketplace, a set of tools for the Epiq Discover eDiscovery platform, includes these nine for that kind of work:

```
list_projects
create_project
get_project_overview
list_custodians_and_sources
list_fields
browse_files
manage_files
manage_folders
delete_file
```

`list_projects` belongs to the opening step of the workflow, in which the project is resolved before any action is taken. Two tools in this group, `create_project` and `delete_file`, are classed as destructive and require human approval. Projects and folders can be referred to by name, and the tools resolve those names server-side.